**Worked example: from first draft to weekly re-sync in Claude Cowork**

Priya maintains her company's design system. She uses Claude Cowork to build /on-brand, a shared skill that enforces brand rules, from a folder on her laptop named Brand / System-Source.

Before asking for the skill, she drops an example she likes into the folder so that Claude will match its structure and voice. She also adds "flag anything you're not confident about" to her prompt, which tells her where to look first in the result.

The first version is a starting draft. Priya waits until Claude gives her one that passes her own brand review, then hardens it:

```text
Edit the /on-brand skill with my feedback.
```

Over a few minutes of conversation she layers in her exception list, the sub-brand variations, her accessibility minimums and the phrasing she never wants to see.

Next she makes the skill track the brand as it evolves. She could open Scheduled in the sidebar, but she asks Claude to set up the scheduled task instead:

```text
Set up a scheduled task for Mondays at 9am: re-read Brand / System-Source and the Figma library and rebuild /on-brand, then give me a short changelog of what the skill now enforces differently.
```

The task, "Brand skill re-sync," re-reads the folder and the Figma library each Monday at 9:00 AM, drafts an update to /on-brand and gives her the changelog. Because the folder is on her computer, Claude can access it only if the laptop is on and awake and the Claude desktop app is open, so she leaves it that way on Monday mornings.